Before a board meeting, a chief financial officer wants to see which departments spent the most, whether costs are drifting upward, and whether anything looks unusual. She also wonders what would actually produce those answers if she asked a chat assistant. With the Payhawk plugin for Claude, finance teams can ask analytical questions such as spend by team, trends and anomalies. Payhawk's marketplace listing states that these questions are answered server-side by Payhawk's insights engine. She phrases the question to Claude in plain language, for example asking for spend by team, and the analysis comes from that engine on Payhawk's side. Her company must have an active Payhawk account for the plugin to work.